**Shares made to people who have not yet joined the organization**

A share of a project or skill created for an email address that does not yet belong to an organization member is a pending share. Anthropic's Compliance API activity feed logs its creation as `pending_share_created`. Should the share be revoked while the invitee has still not joined the organization, the feed logs `pending_share_revoked`. The request below lists those revocations:

```
GET /v1/compliance/activities?activity_types[]=pending_share_revoked
```